Not every cloud deployment of Claude Opus 4.5 was bound by the January 22, 2027 retirement date. Anthropic's November 23, 2026 announcement covered the platforms it runs itself, such as the Claude API and Claude Platform on AWS, and left partners to set their own schedules. A developer who reaches the model through a partner should look up its date in that partner platform's model table. The two partner-operated platforms are Claude Models on Google Cloud (Google managed) and Amazon Bedrock.